An operations manager at a marketing firm wants a colleague, Jonah, to look after Claude in one busy Slack channel. Jonah already has other access that he uses daily, and the manager doesn't want a quick assignment to take any of it away by surprise.

The assignment happens in Claude Tag admin settings, where she adds Jonah as a channel manager. Adding a channel manager can move that member to Custom roles, and the move can remove the member's other access. Claude Code 2.1.295 (October 8, 2026) added a confirmation in Claude Tag admin settings that appears before adding a channel manager moves the member to Custom roles.

When the confirmation appears, she checks what access Jonah has before she accepts, because the risk of losing access remains once she confirms.